Sofia's team has a `/release-notes` skill in Claude Code that runs a shell command to gather recent commits. During a code freeze she wants such requests stopped, and she worries the embedded command might fire anyway before the rejection takes effect.

The skill injects its shell command with the `` !`<command>` `` syntax. Sofia can stop it with a `UserPromptSubmit` hook, the handler Claude Code runs on a submitted prompt before Claude processes it. When that hook blocks a prompt that is a skill or custom command, the command does not run, and the shell commands the skill injects do not run either.

The hook sees the line as typed, and in the VS Code extension a file path or selected text can precede it, so her check shouldn't look only at the start. It blocks by returning:

```json
{
  "decision": "block",
  "reason": "Release commands are paused during the code freeze"
}
```